**I saw that custom tools in the Claude Agent SDK go into an "MCP server". Does that mean I have to launch a separate process or host something just to give my agent one Python function?**

You don't. Despite the name, `create_sdk_mcp_server` builds an in-process MCP server, with no subprocess and no network transport. It bundles tools that you defined with `@tool`:

```python
import json
from claude_agent_sdk import create_sdk_mcp_server, tool

@tool("check_policy", "Look up the expense policy for a category.",
      {"category": str, "amount": float})
async def check_policy_claude(args):
    result = {"category": args["category"], "requires_receipt": args["amount"] > 25.0}
    return {"content": [{"type": "text", "text": json.dumps(result)}]}

policy_server = create_sdk_mcp_server(name="expense", tools=[check_policy_claude])
```

The server, here `policy_server`, is the unit that you pass to the agent, in place of the bare decorated function.